Raising a number to the power 0.5 gives its square root, and that was how an agent applied the quadratic formula in the sample report of the Claude Cookbook's "Tool evaluation" recipe (September 2025, model configured as `claude-sonnet-4-6`). With a = 3, b = -7 and c = 2, it sent this expression and got 2.0 back:

```python
(-(-7) + ((-7)**2 - 4*3*2)**0.5)/(2*3)
```

The `**0.5` form was needed because an earlier attempt with `sqrt` had errored in the recipe's example `calculator` tool.